**Q: I'm new to srt and tempted to just give it generous write access so things stop failing. What could go wrong?**

Overly broad write permissions in Anthropic Sandbox Runtime (srt) can enable privilege escalation attacks. Three kinds of location are dangerous: directories containing executables in `$PATH`, system configuration directories, and user shell configuration files such as `.bashrc` and `.zshrc`. If a sandboxed process can write there, code can end up executing in a different security context when other users or system processes access those files.

Writes are set in `~/.srt-settings.json`. This example allows writes to the current directory and denies one folder:

```json
{
  "filesystem": {
    "denyRead": [],
    "allowWrite": ["."],
    "denyWrite": ["~/sensitive-folder"]
  }
}
```